**Executing a `batch_tool` call in Python**

A `batch_tool` call, in the Claude Cookbook pattern published March 5, 2025 for the Claude API, wraps several tool invocations that your code must run. Loop over `tool_input["invocations"]`, pass each invocation's `name` and parsed `arguments` to the dispatcher `process_tool_call`, and return the outputs joined by newlines. Because `arguments` is a JSON string, it must go through `json.loads` first.

```python
import json

def process_tool_call(tool_name, tool_input):
    if tool_name == "get_weather":
        return f"The weather in {tool_input['location']} is 72 degrees and sunny."
    elif tool_name == "get_time":
        return f"The time in {tool_input['location']} is 12:32 PM."
    else:
        raise ValueError(f"Unexpected tool name: {tool_name}")

def process_tool_with_maybe_batch(tool_name, tool_input):
    if tool_name == "batch_tool":
        results = []
        for invocation in tool_input["invocations"]:
            results.append(
                process_tool_call(invocation["name"], json.loads(invocation["arguments"]))
            )
        return "\n".join(results)
    else:
        return process_tool_call(tool_name, tool_input)
```